**How long are the specimen storage, governance and safety oversight parts supposed to be when Anthropic's clinical-trial-protocol skill writes a protocol?**

Each of those subsections has its own line budget. The budgets are set in the Step 4 subskill, "Clinical Protocol Operations and Statistics", which lives in `references/04-protocol-operations.md` of the clinical-trial-protocol skill in the anthropics/life-sciences repository. Section 10.4, Future Use of Stored Specimens and Data, gets about 30 lines. Section 10.5, Key Roles and Study Governance, gets 40 lines, and Section 10.6, Safety Oversight, gets 50. All three belong to Section 10, Supporting Documentation and Operational Considerations, which is budgeted at 400 lines overall.